One pairing won back about half of what its advice cost, and a later one won back almost nothing. On Anthropic's internal agentic-coding benchmark, the later case had $1.55 USD of consultations per attempt and working-model spend of $1.36 USD, against $1.38 USD unadvised at `high` effort. That was the September 2026 Claude Opus 5.5 executor with the released Claude Fable 5.1 as advisor. The earlier case, a $1.26 USD saving against $2.47 USD of consultations, was August 2026's Claude Opus 5 executor with a pre-release Claude Fable 5.1.